# Listing remote sessions in the Compliance API

A remote session is a Cowork session that runs in a cloud environment managed by Anthropic. The Compliance API enumerates these sessions through one call, List remote sessions:

```http
GET /v1/compliance/apps/sessions/remote?limit=500
anthropic-version: <version>
x-api-key: <key>
```

The endpoint takes an `anthropic-version` header and an optional `x-api-key` header. With no filter, the list covers every child organization that the key may read. Up to 500 `organization_ids[]` values restrict it to chosen child organizations.

What comes back is an index, not the conversations themselves. Every entry in the `data` array holds session metadata only, and the transcript of a session has to be fetched from the messages endpoint. The metadata includes the session's `id`, its `created_at` time (RFC 3339, UTC), the `organization_uuid` it belongs to, and `claude_project_id`, which is null for a session with no project binding. Ownership is split between two fields. `agent_id` identifies the automated agent that owns the session and is null when a user owns it; `user` and `agent_id` are never both set.

Results arrive in pages of at most `limit` sessions, where `limit` defaults to 100 and ranges from 1 to 500. Paging moves forward only. A client sends the response's `next_page` value as the `page` parameter of the next request and finishes when `next_page` is null. That token is opaque and its format may change without notice, so it is passed back unread.

One failure affects the whole request. If any organization that the request covers, or the key's own organization, has compliance settings that do not allow its remote sessions to be listed through the Compliance API, the response is a 403 with the `error_code` `organization_compliance_restricted` in `error.details`. It contains no sessions and does not name the organization.